**Which user and system event types exist in Bedrock Managed Agents sessions?**

*I'm writing a switch statement over session events on Amazon Bedrock. What are the `user.*` and `system.*` cases?*

The beta List Events endpoint for Managed Agents sessions on Amazon Bedrock names seven user types and one system type:

- `user.message`
- `user.interrupt`
- `user.tool_confirmation`
- `user.custom_tool_result`
- `user.define_outcome`
- `user.tool_result`
- `user.mcp_elicitation_response`
- `system.message`

Two of them come with caveats. Bedrock does not support outcomes, so a request that sends `user.define_outcome` fails with a 400 error. Naming `user.mcp_elicitation_response` in the `types[]` filter also returns a 400 if the service doesn't support MCP elicitation; in that case, retry without it.